**Chat history identity in Claude for M365**

The identity that Claude for M365 stores conversations against depends on the sign-in. With a Claude account sign-in, the identity is that account, and this includes deployments managed from the Enterprise Admin Console. Other third-party platform deployments have no Claude account, so the add-in takes the Microsoft Entra ID sign-in already present in Office and makes a one-way hash of the directory object ID. The history key contains nothing readable about the user. The hash is identical for that user on every device, and usage events include it.